# Postmortem: relink emails sent to customers who were still connected

**System:** a document assistant calling `claude-sonnet-5` on the Claude API with linked billing (beta, part of Claude Platform OAuth, and subject to change). Each request uses a customer's access token so that the customer's Claude organization pays. A *connection* is the record that ties that organization to one of our user profiles.

**What happened.** Two workers cached the same customer's access token. Worker A refreshed the OAuth tokens. Worker B kept sending the older token and received a 401 `authentication_error` with "revoked" in `error.message`. Our handler matched that word and emailed the customer a request to link again.

**Why the handler was wrong.** A refresh revokes the earlier access token as well, so the word "revoked" doesn't prove by itself that the connection ended. The 401 says only that this token no longer works, whether from expiry, replacement by a refresh, or revocation. Worker B needed the newest token and nothing else.

**A second gap.** The review found that we detected ended connections from the 401 alone. Once a connection ends, each request with its token can return either the 401 or a 403 `user_profile_billing_not_authorized`, and the order isn't fixed. Code that expects one to precede the other will misread the sequence.

**Changes made**

1. On a 401, the worker reads the newest stored access token and resends.
2. If the failing token is already the newest, the worker refreshes the OAuth tokens.
3. A relink email goes out only when the profile shows as **Unlinked**, when we have no refresh token for the customer, or when the refresh fails with `invalid_grant`.
4. No logic depends on the text of `error.message`.